**Q: If I call Amazon Bedrock with `global.anthropic.claude-sonnet-5-6`, my requests still stay in my own geography, right?**

You can't count on that. The first part of the ID, `global`, gives AWS permission to route your Claude Sonnet 5.6 requests anywhere in the world. Confining them to a single geography requires an ID that begins with that geography's prefix in place of `global`.

One check comes before the switch: look up which prefixes Claude Sonnet 5.6 takes on Amazon Bedrock. The prefix for your geography may not be among them, even if your present model uses it. If worldwide routing suits the workload, `global.anthropic.claude-sonnet-5-6` is the ID to send to `bedrock-runtime`, the endpoint behind the `InvokeModel` and `Converse` APIs.